# Review notes: a dashboard for iOS Simulator actions in Claude Desktop

The change under review adds four panels built on `claude_code.host.mobile_simulator.action`, the OpenTelemetry event that Claude Code v2.1.213 or later exports for actions handled by Claude Desktop's built-in iOS Simulator tools. The proposed filters:

```text
Blocked calls:     sdk_host.decision = "reject"
Claude's requests: count of all sdk_host.action values
Error messages:    sdk_host.error_type
Screen was read:   sdk_host.screen_read is present
```

**Blocked calls.** This panel will stay empty. `sdk_host.decision` only ever holds `"accept"`, which includes cases where the simulator tool refuses, such as for a device that the user didn't allow. Point the panel at the tool decision events with `decision: "reject"`, which is where rejections by permission policy show up.

**Claude's requests.** The count can include actions that Claude never asked for. Claude Desktop can log `"attach"` when it connects to a simulator for a `launch` call awaiting user approval. Also separate `"unknown"`, used for some invalid calls like one naming two devices, from ordinary actions such as `"tap"`.

**Error messages.** Rename this panel. `sdk_host.error_type` holds a category (`"no_device"` and `"tool_error"` are examples) or the error type's name, never the message. It exists when `sdk_host.success`, taken from the call's final result, is `"false"`. A latency panel could use `sdk_host.duration_ms`, the run time in milliseconds.

**Screen was read.** Presence isn't success. The attribute appears on some calls that ask to read the screen after the action, and reports whether Claude received the accessibility tree, the list of on-screen elements and text. Count `"agreed"`, `"changing"`, `"spinner"` and `"unchanged"` as received, and `"failed"`, `"stopped"` and `"two_screens"` as not received. The tree can't be displayed, because the event doesn't contain it.